A Claude for Government session, which is one sign-in from a browser or Claude application, can end before it expires. The user can sign one out from the web portal's **Sessions** tab, or end the current one with the **Sign out** button in the page footer. An administrator can sign the user out everywhere, ending every session. A move by the agency to another organization ends the sessions that already exist. Deactivation of the account or the organization by an administrator invalidates every session immediately.